**The agent view input starts a new session each time**

The input at the bottom of agent view, Claude Code's research preview screen for background sessions, treats every prompt as a new session. Typing a second prompt and pressing `Enter` launches another session alongside the first; it is not sent as a follow-up to the first. You can run several sessions in parallel this way. Each one uses your subscription quota independently, so consider that before dispatching many at once.